# Which vault credential type fits? A decision guide for the Claude API (beta)

Every request to the beta endpoint `POST /v1/vaults/{vault_id}/credentials` must carry an `auth` object, and `auth.type` is `"mcp_oauth"`, `"static_bearer"` or `"environment_variable"`. These questions lead to the right one for a Managed Agents setup.

**Does the agent reach an MCP server that uses OAuth?** Choose `"mcp_oauth"`. Supply `access_token`, the OAuth access token that is sent to the server, and `mcp_server_url`, the address of the server that the credential authenticates against. The token may be 1 to 8192 characters with no control characters, and the URL 1 to 2047 characters.

**Does the MCP server accept a fixed token instead?** An API key or personal access token belongs in `"static_bearer"`. Its required fields are `token` (1 to 8192 characters, control characters excluded) and `mcp_server_url`.

**Should a secret be placed into the agent's outbound requests?** Use `"environment_variable"`, which needs `secret_name`, `secret_value` and `networking`. The value holds 1 to 4096 characters without control characters. It is write-only, so no response ever returns it.

## A second choice for environment variables

The `networking` object decides which outbound hosts get the secret substituted.

| `networking.type` | Where the secret is substituted |
|---|---|
| `"limited"` | Only on requests to hosts named in `allowed_hosts` |
| `"unrestricted"` | On any host that the network policy of the session's Environment permits egress to |

With `"unrestricted"`, the Environment's network policy becomes the sole boundary on where the secret can reach. When the destination hosts are known in advance, `"limited"` lets the credential itself name them.